**Q: validate-plugins clones third-party plugin repos in CI. My understanding is that it never runs their code. Is that accurate?**

That is accurate. In the `validate-plugins` action from anthropics/claude-plugins-community, external plugin validation is step 30. It clones the plugin into an isolated temp directory and checks out the exact pinned SHA. The only thing it then runs is `claude plugin validate`, which is a static manifest check. The action's README states the guarantee directly: "No code from the cloned repo is executed." By default step 30 handles the changed external entries, and with `validate-all-external` it scans all external entries for nightly drift detection.